**Telling a finished thread from one that is retrying**

A client watching threads in a beta Managed Agents session on Amazon Bedrock needs to know whether a thread is gone for good or only recovering. A thread that will take no more input is announced by `session.thread_status_terminated`. One that ran into a transient error and retries on its own is announced by `session.thread_status_rescheduled`. Following the primary stream is enough to see these changes for child threads, since both events are cross-posted there in addition to the thread's own stream. List them with `GET /anthropic/v1/sessions/{session_id}/events`.